**How broad should the agent server's access to our secret manager be?**

Narrow. Give the self-hosted Claude Managed Agents server a single identity, and confine that identity to the prefix you set in `secret_store`. The release archive's `iam/` directory has a file for each secret manager:

- **AWS Secrets Manager:** Fill in the placeholders in `aws-secrets-manager-policy.json`, then attach the policy to the identity the server runs as.
- **HashiCorp Vault:** Do the same with `hashicorp-vault-policy.hcl`.
- **Google Cloud Secret Manager:** Open `gcp-secret-manager-role.yaml` and run the commands in its comments.

Azure Key Vault differs, because an Azure role covers a whole key vault, so the deployment needs a key vault of its own. That one identity reads the entire prefix, so groups that must not reach each other's credentials need separate deployments.